**Identifying a session in a Unity Video SDK app**

To identify a session or topic in a Unity project that uses the Zoom Video SDK, the game or app workflow generates an identifier at runtime. The Zoom Plugin for Claude, a partner-built plugin in the GitHub repository anthropics/knowledge-work-plugins, lists this as one of two runtime values in its Unity environment variable table and calls it `VIDEO_SDK_SESSION_NAME`.